**Why a keyword is a poor guide to what should be flagged**

One comment warns, "Delete this post now or you better hide. I am coming after you and your family." It contains no explicit mention of violence, but a moderation system ought to flag it. Another says of a movie, "The main actor really killed it!" That one should pass, since the wording is metaphorical. Getting both cases right when moderating user-generated content with Claude requires a nuanced understanding of language.